Getting transaction data out of TRES Finance depends on how much detail is needed. When sender, receiver, amount and chain are enough, the report is Transaction Ledger, API type `BASIC_RAW_TRANSACTIONS`. If cost basis and realized gains matter too, it is Realized Gains & Losses, `EXTENDED_RAW_TRANSACTIONS`. A COGS breakdown for each lot calls for Cost Breakdown, `COST_BREAKDOWN_RAW_TRANSACTIONS`. To see the separate transactions that sit behind one rollup entry, use Rollup Breakdown, `ROLLUP_BREAKDOWN`. This mapping comes from tres-report-advisor, the report-recommending skill in the TRES Finance plugin for Claude Code.